# Pull request feedback: a slide-building agent retargeted at self-hosted Claude Managed Agents

The pull request changes a slide-building application from hosted Claude Managed Agents to a self-hosted server. Its description reads: "Creates a cloud environment, creates an agent with the `pptx` skill, starts a session, and submits all pending approvals in one request." The reviewer's comments follow.

**On the environment.** Creating a cloud environment returns a `400` error on a self-hosted server. Please switch to a `self_hosted` environment and deploy workers for it. Our workers that run self-hosted sandboxes for the hosted service can be reused, provided that they are reconfigured to point at the new server.

**On the smoke test.** The test passes as soon as the session is created, which proves too little. Sessions start whether or not a worker is polling the environment. Without one, the session stalls at the first call that needs a worker and reports no error. An MCP or web tool call won't expose the problem either, since neither needs a worker. Extend the test until it completes a call that does.

**On the skill.** The server refuses an agent that names any of the prebuilt skills: `docx`, `pdf`, `pptx`, or `xlsx`. Fetch the source from https://github.com/anthropics/skills, upload it as a custom skill, and reference the custom skill.

**On the approvals.** These sessions don't use async tools, so batching is rejected. A request that carries a `user.tool_confirmation` event together with another confirmation, a message, or a tool result gets a `400` error. Loop over the approvals and send one request for each. Only sessions with async tools are free of this limit.